**Briefing: the Kauneonga plugin for Claude**

*What it is.* Kauneonga is a plugin listed in the Claude marketplace, at claude.com/marketplace/plugins/kauneonga. Its purpose is to let a person work with their answering service from Claude. An answering service, in the general sense, takes calls and messages on a client's behalf.

*Who makes it.* The plugin is made by Kauneonga LLC, so the company and the plugin share a name. The marketplace listing carries the label "Anthropic verified."

*What it does.* The listing names three kinds of work that a user can do through Kauneonga:

- check their messages;
- set up follow-up To Dos;
- update who is on call and how those people are reached.

The first of these is a matter of reading what has come in. The second records what should happen next. The third changes the on-call arrangement, and it has two parts: the identity of the person on call, and the way that person is contacted.

*How access works.* Kauneonga is used with the person's own client portal login. That condition applies to all three kinds of work, whether the user is looking at messages, creating To Dos or editing on-call details.

*In one sentence.* Kauneonga LLC's Anthropic-verified plugin brings answering service messages, follow-up To Dos and on-call updates into Claude, under the user's own client portal login.